**Approving file changes during OneSignal onboarding**

A developer onboarding an app onto OneSignal from Claude Code first sees each file change as a diff and is asked to approve it. Secrets, for their part, are kept in environment variables, and the required REST API key is itself set as one. These two commitments come from the Claude plugin marketplace listing for the OneSignal plugin.